Where do the extras go? A developer building an autonomous wine-list editor for restaurants has an MCP server and a couple of skills ready. His first draft files them next to the setting for where the work runs, because they feel like infrastructure.

Claude Managed Agents (beta) draws the line elsewhere. An **agent** consists of five things: the model, the system prompt, the tools, the MCP servers and the skills. An **environment** is the configuration for where sessions run, either an Anthropic-managed cloud sandbox or a self-hosted sandbox. A session is a running instance of the agent inside an environment.

So the MCP server and the skills move into the wine-list editor's agent, beside its model, prompt and tools. The choice of sandbox is the part that belongs to the environment.